An async tool, in Claude API terms, is a slow tool call that receives an answer right away with `status: "running"`. This pattern is one of the exceptions to the usual advice of defaulting to the SDK tool runner (beta), the helper that calls the API, runs your functions and feeds results back automatically. The runner does not support async tools. A developer who wants them writes the agentic loop by hand on the Messages API.